**Matching a situation to a Claude Code account type**

For API access paid with pre-paid credits, log in to Claude Code with a Claude Console account. A company working through an enterprise cloud provider can use Microsoft Foundry, Amazon Bedrock or Google Cloud's Agent Platform. Staff whose organization hosts its own gateway sign in through that self-hosted Claude apps gateway. The recommended path is a Claude subscription, meaning Claude Pro, Max, Ultra, Team or Enterprise.